**Claude Code is baked into our container image, and the launcher on our SSH host has to run that copy. Must it match Claude Desktop's version exactly?**

Usually not. When a corporate launcher on an SSH host has to run its own copy, Claude Desktop on 3P accepts the version it passed plus up to 30 patch releases after it. It rejects pre-release builds and any release that needs a newer Claude Desktop.

An exact match is still required for a launcher on the device itself, on a device where `sshHostProgramsPreinstalled` is `true`, on a device configured from the Enterprise Admin Console, and on Claude Desktop versions before 18.35363.0.